# Troubleshooting: `nothing to resume` in a Claude Code workflow

**Symptom.** You ask Claude to relaunch an earlier dynamic workflow run (a script-driven run of many subagents in Claude Code), and the relaunch fails with `nothing to resume`.

**Cause.** Claude Code couldn't find any saved results for that run. It reports the error rather than starting the run over by itself, and it does so in local sessions and cloud sessions alike.

**Fix.** Ask Claude to start the workflow over as a new run.

**In a background session.** The same fix applies when the error appears there. Also check how the run began. When Claude started it from the path of a script file outside `~/.claude/projects/`, for example one in your working directory, Claude can't relaunch that run in the background session.

**Where saved results normally live**

- *Local session ended with `Exit and stop tasks`, or without being offered `Move to background and exit`.* The run stopped when the session did, and its results remain under that session's directory in `~/.claude/projects/`. Run `claude --resume` in your shell to return to the session, then ask Claude to relaunch the workflow.
- *Cloud session.* Claude Code also stores the results with the session's conversation history, and that history survives when the session's VM is reclaimed. Reopen the session and ask for a relaunch, and completed agents still return their saved results.

**A case that looks similar.** If you opened a fresh session and the workflow began again from the start, that is expected. A fresh session has no earlier run for Claude to relaunch, so Claude starts the workflow over.